**Q: I'd like my backend to react when a session's outcome evaluation finishes. I assumed the webhook would contain the evaluation result itself. What does it actually hold?**

It holds identifiers only. The Claude API's beta webhook type for this moment is `BetaWebhookSessionOutcomeEvaluationEndedEventData`, and its `type` is `"session.outcome_evaluation_ended"`. The remaining fields are `session_id`, `organization_id`, `workspace_id` and `id`, all strings, and none of them is a result field.

```json
{
  "type": "session.outcome_evaluation_ended",
  "organization_id": "...",
  "session_id": "...",
  "workspace_id": "...",
  "id": "..."
}
```

Match on that `type` string and take the session from `session_id`. Avoid building on `id`, which is deprecated in favor of the resource-named field.